`singlestore-knowledge` is the skill in the SingleStore plugin for Claude Code that covers SingleStore fundamentals and performance. Its topics include architecture (aggregators, leaves and Helios clusters), shard and sort keys, rowstore versus columnstore, reference tables, indexes, projections and MySQL compatibility gaps. It is one of the three skills in the plugin that SingleStore made.